Message Batches API requests accept most of what the Claude Messages API offers, including vision, tools and caching. The exceptions fall into two groups. First, a batch request can't set `stream`, `speed`, `fallbacks` or `max_tokens: 0`, and this holds even where the Anthropic Java SDK builder has a method for the setting. Second, a batch request can't use async tools, which means the wait tool or a `status` on a `tool_result`.